**List Bundle Domains and Create Bundle Domain (Claude Tag)**

List Bundle Domains and Create Bundle Domain manage the hosts that a Claude Tag Bundle allows or blocks. Both are in Anthropic's beta Organization API and use one path.

```
GET  /v1/organizations/claude_tag/bundles/{bundle_id}/domains
POST /v1/organizations/claude_tag/bundles/{bundle_id}/domains
```

The `GET` lists the allowed or blocked hosts, newest first by `created_at`. The `POST` allows or blocks requests in the sessions that can use the Bundle. In an Anthropic-hosted environment, a Bundle Domain does not apply to Claude's fetch tool or to API requests and Git operations on GitHub.